**One tool call or many: what has to go back to Claude**

An order-lookup bot might make just one tool call, while a reporting agent might make five. If both run on the Claude API with adaptive thinking, their developers share a job, which is returning Claude's reasoning to the API in the correct way. That reasoning comes in thinking blocks, and handling their return is the subject of the cookbook entry named "Use thinking with tools."